**Query submission in the Ruby MCP tutorial client**

`client.rb`, the Ruby client in the Model Context Protocol (MCP) tutorial "Build an MCP client", begins handling each submitted query by getting the list of available tools from the MCP server. It sends the user's query to Claude together with descriptions of those tools, mapped to Anthropic's tool format (`name`, `description`, `input_schema`). The decision about which tools to use is left to Claude, and using none at all is one of the possible outcomes.